# Decision Guide: Does Claude Enterprise IP Allowlisting Cover What You Want to Restrict?

IP allowlisting lets administrators on a Claude Enterprise plan control which IP addresses can reach Claude through their organization. It adds a layer of security by accepting requests only from approved network locations. The feature is limited to Enterprise plans. Use the table to see what the allowlist covers once it is on.

| You want to restrict | Limited to allowlisted IP addresses? |
|---|---|
| Chats and projects | Yes |
| Artifacts, including Claude Docs and other artifact types | Yes |
| Artifact links shared within your organization | Yes |
| Live editing and collaboration in Claude Docs | Yes |
| Access to Claude Docs from connected tools | Yes |
| Artifacts shared outside your organization | No |

## If everything you care about is a "Yes"

The allowlist handles it. Those items are available only from the IP addresses you approved.

## If you also want artifacts kept behind the allowlist

The allowlist doesn't limit artifacts shared outside your organization, so a second change is needed. In Organization settings > Artifacts, turn off both of these settings:

- **External sharing**
- **Email invitations outside your organization**

One exception remains after that change: artifacts you've allowed for external sharing individually stay available outside your allowlist.

## If some artifacts should reach outsiders

External sharing and IP allowlisting can coexist. People outside the organization can open an externally shared artifact without being on your allowlist, while chats, projects and artifact links shared within the organization remain tied to your approved addresses.